# How to point Claude Desktop on 3P at a gateway and export the result

These steps connect Claude Desktop on third-party (3P) to an LLM gateway that you host, using a static API key or a helper script. Single sign-on follows a separate setup for the configuration step. Do the work on one device, and export only after it passes the tests.

1. Open **Developer > Configure Third-Party Inference…**.
2. In the **Connection** section, set **Inference provider** to **Gateway**.
3. On the **Gateway credentials** card, set **Credential kind** to **Static API key** or **Helper script**.
4. Enter the **Gateway base URL**, for example `https://llm-gateway.example.corp`. Stop before `/v1`, since the app appends `/v1/messages` on its own.
5. Supply the credential. With a static key, fill in **Gateway API key**, using a placeholder if your gateway has no key. With a helper, enter the absolute path to the executable in **Helper script**.
6. Set **Gateway auth scheme** to **Bearer**, the default, or to **x-api-key**.
7. Click **Test connection**, which sends a test request to the gateway.
8. To try real sessions, click **Apply Changes** and **Save & Restart**. Send one message in the Claude tab and another in the Code tab.
9. Test Auto mode checks as well.
10. Open the configuration window again and click **Export**.

The export is a file for your mobile device management (MDM) system: a `.mobileconfig` file for macOS or a `.reg` file for Windows. Deploying it carries the tested configuration to the rest of the fleet. If the gateway requires mutual TLS, set up the client certificate before step 7.